**`session.id` as a filter for Office agents spans**

`session.id` is the span attribute that isolates one continuous add-in session in Office agents telemetry sent to a custom OpenTelemetry collector. In a direct provider deployment (Amazon Bedrock, Google Vertex AI, or a gateway), filtering on it is the first step of reconstructing activity, since `user.email` and `user.account_uuid` are not on the spans. The filter separates the session; tying it to a person takes a further correlation with identity provider logs.